**Q: Our team builds the quarterly workbook, deck and report in separate tools and reconciles them by hand. We're moving this to the Claude API for production. What pattern should we look at?**

Look at chaining multiple Claude Skills into a pipeline, where a script calls one document Skill after another. The Claude Cookbook notebook "Claude Skills for financial applications" (October 15, 2025) calls this pattern essential for production systems that need to generate multiple related documents from the same data source. It describes that work as something that would traditionally require multiple tools and manual coordination, which matches your situation. The notebook's Python example uses the Anthropic SDK 2.0.0 or later and runs the `xlsx`, `pptx` and `pdf` Skills in sequence to produce an Excel analysis, a PowerPoint summary and a PDF report.